**Where does each tool's result come from?**

An agent in Claude Managed Agents might have a built-in tool, a tool from an MCP server and a custom tool that the application runs itself. For the built-in tool (part of `agent_toolset_20260401`), the call is reported as `agent.tool_use` and the result arrives as `agent.tool_result`. The MCP tool's output arrives as `agent.mcp_tool_result`, and its call as `agent.mcp_tool_use`. The custom tool works differently: the client supplies the output by sending `user.custom_tool_result`, in answer to the invocation reported by `agent.custom_tool_use`.